**Inference Hooks: Security Checks Before a Prompt Reaches Claude**

Inference hooks are a feature that Anthropic announced in beta on August 5, 2026. They give an organization's security tools, including its data loss prevention tools, the ability to check prompts before those prompts reach Claude. Anthropic published the news in its changelog under the headline "Your security tools can now check prompts before they reach Claude."

The mechanism rests on a server that belongs to the organization. The organization points Claude at its AI security server, and from then on each governed prompt is held while that server decides. The decision is called a verdict, and it takes one of two values: allow or deny. The server reaches its verdict using the policies that the organization's compliance team already has.

Three products fall within the feature's reach. A governed prompt waits for its verdict whether it was written in claude.ai, in Cowork, or in Claude Code.

Access is defined by both account type and role. The beta is for Enterprise organizations, and the person who sets up inference hooks needs the Owner or Primary Owner role.

The Inference hooks settings contain an option named "Enforce verdicts." Anthropic's announcement pictured the settings with that option switched on and with prompts being sent to the organization's endpoint first.